**We're a bank picking a first project for AI agents, and a colleague says customer service is the usual place to begin. Is she right?**

Anthropic agrees with her. Its October 30, 2025 article "Building AI agents for financial services" calls customer service operations a natural starting point because the area had already proven successful. It noted that multilingual virtual assistants were handling hundreds of millions of interactions annually, serving millions of users across language groups. Customer service agents also automate routine tasks such as balance inquiries and card replacements, which Anthropic says reduces wait times and delivers 24/7 responses while suggesting relevant products.